Starting a session in Claude Managed Agents (beta) involves pointing at an agent by ID and version and at an environment by ID. The agent itself carries a name, a model such as `claude-opus-5-6`, and its tools. In Python, with an SDK `client` and an existing `environment` object, the agent comes from `client.beta.agents.create()` and the session from `client.beta.sessions.create()`:

```python
agent = client.beta.agents.create(
    name="Task Runner",
    model="claude-opus-5-6",
    tools=[{"type": "agent_toolset_20260401"}],
)
session = client.beta.sessions.create(
    agent={"type": "agent", "id": agent.id, "version": agent.version},
    environment_id=environment.id,
)
```